**BioRender in the Claude Marketplace: a briefing**

BioRender is one of the plugins listed in the Claude Marketplace, the catalog hosted on claude.com. Its entry is at https://claude.com/marketplace/plugins/biorender, an address that places it in the marketplace's plugins area under the identifier `biorender`.

The listing sums up the plugin in one line: "BioRender MCP server for creating and accessing scientific illustrations". That line identifies what the plugin is, what it deals with and what it is for.

*What it is.* The plugin is described as an MCP server. MCP stands for Model Context Protocol, and an MCP server is a service that makes tools or content available to an AI application through that protocol.

*What it deals with.* The subject matter named in the description is scientific illustrations.

*What it is for.* Two activities are named, creating illustrations and accessing them.

This account of the plugin's purpose is the listing's own description. The same page carries an "Add to Claude" link, which opens in a new tab.